`undo_edit` is a text editor tool command whose handling code should be deleted when an application migrates from Claude Sonnet 4 to Claude Sonnet 5.6. The same migration requires version `text_editor_20250728`, since Claude Sonnet 5.6 accepts no other text editor version, with the tool named `str_replace_based_edit_tool`. An application that also uses code execution should upgrade that tool to `code_execution_20260521`.